**Whose move is it? Sorting failed links by who can fix them**

When linking fails in Claude Platform OAuth linked billing (beta), no connection is made between the customer's Claude organization and the app's user profile. Sorting causes by owner keeps customers from retrying something only the developer can repair.

**The developer's move, checked first on any `access_denied`**

- *Who can link.* If the setting shows "only" after your organization's name, nobody can link. Select **Any Claude user** on the **Settings** tab and click **Save changes**.
- *Test users.* While the app isn't live, a person absent from this list can't link, and returning to the app sends `error=access_denied` with your `state` value. Add the person or publish the app.

**The person's move, once the app is ruled out**

The approval page can be left with no organization to offer, and coming back from it gives `access_denied`. That happens when the person holds neither the Admin nor the Billing role in any Claude organization, when their only organizations are of a kind that can't link, or when the app is live and their only organization owns it. Say that linking didn't complete, ask them to check their Claude account and their role in the intended organization, and issue a new pushed authorization request for the next try.

**A shared move**

With `user_profile_already_linked` and a description starting `This organization already has an active connection`, you check whether any profile of this customer shows as **Linked**. If none does, the person might have selected an organization belonging to another of your customers. Send them through approval again and ask them to check the organization they select.